# Architecture decision record: a dedicated workspace for Enterprise Frontier Safeguards traffic

**Context.** An engineering group runs two applications on Claude Platform, a code search tool and a report generator, and both currently send requests through the Default Workspace. The group wants Enterprise Frontier Safeguards (EFS), a beta offering configured in the Claude Console, for the report generator only.

**Constraints.**

- The switch for EFS belongs to the workspace. Once it is on, every request to every model in that workspace is covered, and no single model or call can be left out.
- The Default Workspace is not able to use EFS at all.
- Getting access leaves EFS off in every workspace, but it turns on the Compliance API for the organization. The organization cannot withdraw its own access later; only a request to the Anthropic account team removes it.

**Decision.** The report generator moves to a separate workspace, and EFS is turned on there. The code search tool stays where it is.

**Sequence.** Setup has five parts. The group gets access, adds its cloud resources (storage buckets and encryption keys), and only then turns EFS on for the new workspace. The fourth part, a policy for new workspaces, is optional and is postponed. Checking the setup finishes the work.

**Limit of this pattern.** Splitting by workspace selects which traffic uses EFS, but it does not work for protected health information (PHI). EFS is not a HIPAA-eligible service, and a Business Associate Agreement (BAA) does not cover it, so PHI must never reach an EFS workspace. A second workspace in the same organization is not sufficient separation, and any PHI workload has to run in an organization that does not get EFS.